**I'm doing a long live-debugging session in Claude Code and want quicker replies. Can I make the faster mode stick instead of turning it on by hand?**

Yes. Set the `fastMode` key in a Claude Code settings file:

```json
{
  "fastMode": true
}
```

It is a Boolean and works in user, project, local or managed settings. With `true`, sessions where fast mode is available run with it on; `false` keeps it off, and so does leaving the key unset, which is the default. Fast mode trades a higher cost per token for speed, which fits live debugging and rapid iteration. On Fable 5.2 a saved `true` also needs you to run `/fast` while using that model, and on Google Cloud's Agent Platform and Claude Models on Google Cloud (Anthropic managed) a saved `true` is ignored.